**Decision Guide: Code, Agent, or Human Under "Third Way Engineering"**

"Third way engineering" is Rocket Money's name for the philosophy behind Rowan, its financial assistant built on Claude. Aaron Dignan, VP of Product & AI, rejected both being "agent-pilled" and being programmatically stuck in the past. He asked listeners to picture ASI (artificial superintelligence) arriving tomorrow: it would not cancel a streaming subscription by hand in the browser again and again, but would notice the pattern and write code. Rocket Money tries to behave as if that intelligence were already here. The questions below follow what Dignan and Chase Adams, VP of AI Engineering, told Anthropic.

**Does the task repeat, like a cancellation?** Assign it to code. Adams said it should become a procedure that a computer runs over and over until it breaks.

**Has the procedure broken?** Bring in an agent. A changed website is the usual cause. The agent finds the break, self-heals the process, and converts it back into code that runs on autopilot.

**Is it unclear whether an action finished?** Rocket Money has Claude classify whether the agent completed the work, such as whether a cancellation succeeded.

**Did the action fail?** The agent classifies the reason, then a human in the loop decides the next step.

**Does an answer look made up?** Rocket Money's experience points toward the data. Adams reported no meaningful hallucination patterns with Rowan's beta users so far, and said that suspected cases turned out to be data problems under the hood.

Adams said the idea clicked with Agent Skills, because a Skill can hold scripts and not just markdown files. The team realized it was already working that way and wrote the idea into a document that the whole team follows.